# Mentor's margin notes on a Sign in with Claude task list

A junior developer listed the work left after creating an OAuth app in the Claude Console for Sign in with Claude (beta). The product has a website with a back end and a connector. A mentor annotated the list.

**1. "Write the connector sign-up. Skip the website instructions."**
Note: Don't skip them. Sign-in code can send users to Claude from an app or website, or from a connector, and the connector flow builds on the app and website steps. The overall order is code, then testing with test users, then publishing for review.

**2. "Register the connector's redirect URI after launch."**
Note: Register it before publishing, along with every other redirect URI that we need. A later change can start a review and limit sign-in, and a new redirect URI must then be on a proven domain (one that we have shown we control).

**3. "Use `beta.example.com` as the homepage for now."**
Note: The homepage's hostname should be final when we publish.

**4. "Client authentication: do it when there's time."**
Note: We have a back end, so we are a confidential client. Set up a client secret or a signed JWT on the **Client authentication** tab first.

**5. "Submit from the workspace I develop in."**
Note: Only if it is the organization's default workspace. The Console can't send a review from another one.

**6. "Edit the Settings tab, then click Submit for review."**
Note: Click **Save changes** in between. The Console doesn't let you publish with unsaved changes on the app's tabs.